**Q: The `/plugin` Errors tab in Claude Code says `not yet supported in a marketplace entry`. My plugin has no `plugin.json`, and the entry's `hooks` is a file path. Would changing `strict` help?**

Changing `strict` won't help. When a plugin has no `plugin.json`, its marketplace entry is the manifest regardless of the `strict` field. The problem is the form of `hooks`: a file path or an array there produces an error like the one you see on the **Errors** tab. Write the entry's `hooks` field as an inline object instead:

```json
"hooks": {
  "PostToolUse": [
    {
      "hooks": [
        {
          "type": "command",
          "command": "\"${CLAUDE_PLUGIN_ROOT}\"/scripts/process.sh"
        }
      ]
    }
  ]
}
```